A quality manager reruns a write-up after new measurements arrive and worries that her dashboard will now count the problem twice. Later she asks Claude to close an old report that was filed on paper.

In Claude for Manufacturing, the `ncr-writeup` skill keeps one row per nonconformance report (NCR) in the site's Quality Register, keyed `<site>_<ncr_ref>`. A second run on the same NCR overwrites that row by key, following the rule "One NCR, one row," and it keeps the 8D investigation fields that the `root-cause-capa` skill already wrote there.

The paper report is another matter. When asked to close an NCR that has no register row, the skill says that it is not in the register and closes nothing, because the register only knows NCRs run through the plugin.